# Monitoring a long session in the Claude Desktop Code tab

Two different quantities are worth watching during a long Claude Code session in the **Code** tab of Claude Desktop. One belongs to the session alone, and the other belongs to your plan.

## The session's context window

How you check how full the context window is depends on which Code tab layout you have. In the current layout, clicking the context meter beneath the prompt box shows what occupies the window, grouped by category. If the session details panel (the set of cards beside the chat) includes a **Context** card, that card is the place to look instead. In the earlier layout, the usage ring next to the model picker opens a popover with context window usage. Both layouts accept `/context` typed in the prompt box, which prints the per-category breakdown into the chat.

## Plan usage

Plan usage isn't specific to one session or to Desktop: it is shared across all your Claude Code surfaces. Clicking the usage ring shows it. Look for the ring under the prompt box, or at the bottom of the sidebar next to your name.

## Keys for watching and steering

Ctrl+O steps through the view modes, which set how much detail the transcript displays, so you can expand tool calls while investigating and collapse them again afterward. If a response is heading the wrong way, Esc stops it. When the prompt box is empty and a suggested prompt is offered, either Tab or Right arrow accepts it.